An operator who has allowed only a company Git host on a self-hosted Claude Managed Agents server may still be told, in a `400` response, that a repository URL has to be on `github.com`. The message names `github.com` whichever hosts are configured. The server returns this error when the URL's host isn't among the permitted Git hosts, so the thing to check is whether that exact hostname appears in `git.allowed_hostnames`.